A church administrator named Dele already keeps his cards in Stripe's digital wallet and wants Claude Duet to be able to pay for the supplies he asks it to find. He has the app open and cannot tell where the wallet gets hooked up.

The wallet is called Link, and it has to be connected before Claude Duet can pay with it. The connection is made through three selections, in this order:

1. Select the Plugins icon in Claude Duet.
2. Select Payments.
3. Select Link.

Dele therefore starts at the Plugins icon and finds Link under Payments. The Claude changelog gave these steps on October 21, 2026, when it announced the feature in beta for Pro, Max, and Ultra plans in the US, with a US payment method. With Link connected, Claude Duet can pay for purchases that Dele approves.